**Comparison: FullEnrich's Waterfall Enrichment versus Search and Reverse Email Lookup**

The Claude marketplace listing for FullEnrich, a plugin for finding and enriching business-to-business contacts, describes two groups of services that differ in where their data comes from and in the role FullEnrich says it plays.

| | Waterfall Enrichment | Search and Reverse Email Lookup |
|---|---|---|
| Data origin | Third-party contact-data providers, queried in sequence according to the customer's configured provider selection | Professional profile data obtained from data providers |
| Named providers | Published examples include ContactOut, Wiza and Hunter | None named in the listing |
| FullEnrich's stated role | Processes lookups on the customer's instructions | Acts as an independent controller |
| Legal basis | The customer determines the purpose and appropriate legal basis | FullEnrich relies on legitimate interests under GDPR |
| Document cited | Data Processing Agreement (DPA) | Privacy Policy |
| Credits | Enrichment consumes credits | Search previews are free; search exports and reverse email lookup consume credits |

Two points complete the picture. For Waterfall Enrichment, FullEnrich's commitments under the California Consumer Privacy Act (CCPA) are set out in section 3 of the DPA. For Search and Reverse Email Lookup, FullEnrich's role as controller under the General Data Protection Regulation (GDPR) does not remove the customer's duty: customers remain responsible for their own lawful use of the results.

Whichever service is used, the plugin requires a FullEnrich account. The DPA is published at https://fullenrich.com/data-processing-agreement and the Privacy Policy at https://fullenrich.com/privacy-policy.